**Every question my users ask goes to Claude along with our entire product manual. It feels wasteful. Does the API have anything for repeated content?**

It does: prompt caching. The feature reuses previously processed portions of your prompt across API calls. When a large system prompt, document or conversation history appears in request after request, the Claude API reads it from cache instead of reprocessing it, so cost and latency both drop.

Billing has two parts. You pay for a cache write when the manual is first stored, and for a cache read (a hit) when a later request retrieves it. A read costs a fraction of the standard input price, between 0.025x and 0.1x of the model's base input price, and the exact multiplier depends on the model.